**Contextual Retrieval on AWS Knowledge Bases and GCP Vertex AI**

Contextual Retrieval, Anthropic's method of adding chunk-specific context to document chunks to improve retrieval, can be used with AWS Knowledge Bases or with GCP Vertex AI APIs. The Claude Cookbook guide "Enhancing RAG with contextual retrieval" (September 13, 2024) stated that either platform needs a bit of customization to run the method. It suggested reaching out to Anthropic or to the AWS or GCP account team for guidance.